**Q: Where can skills come from for a Managed Agents agent on Amazon Bedrock, when it's defined in Terraform?**

The Anthropic Terraform provider's `anthropic_beta_bedrock_agent` resource has a `skills` list of folders of skills available to the agent, with a maximum of 20. Each entry can use one of two optional attributes, `s3_mount` or `sandbox_path`.

`s3_mount` has three optional fields: `mount_path`, where the folder is mounted in the sandbox; `s3_uri`, the S3 folder; and `region`, the AWS Region of the bucket, such as `us-east-1`.

```terraform
skills = [
  { s3_mount = {
    mount_path = "/mnt/skills"
    region     = "us-east-1"
    s3_uri     = "s3://bucket/folder/"
  } },
  { sandbox_path = { path = "/workspace/skills" } },
]
```

`sandbox_path` takes `path`, the folder's absolute path.